You want the model's tool call to be the gated path to a credentialed custom tool in a self-hosted sandbox for the Claude Managed Agents beta. Setting a permission policy does not achieve this alone. The policy decides if the model's call executes, and code running on the worker's host, agent-issued `bash` commands included, lies beyond what Anthropic can enforce. The fix is to host the tool in a process out of the sandbox's reach. Do this for any custom tool that needs the `always_ask` or `auto` policy.